**Limiting each agent session to $5**

To keep every session launched by a Claude Managed Agents deployment within $5, give the deployment an amount of "500", because the unit is cents. The limit applies to each session the deployment starts, and spend is calculated at public list rates. A session that hits the limit is paused, reporting `budget_reached` as its stop reason in place of making further model requests. Removing the limit or changing it lets the work continue. This feature, which can also be set on one session directly, is the session budget, released August 7, 2026.